Permission modes in Claude Code are settings that define what Claude is allowed to run without stopping to ask. A user makes that decision once, by selecting a mode, and no longer has to approve every action one prompt at a time. The mode should match the job at hand and the level of trust the user is comfortable giving Claude. Once it is selected, Claude Code works at that level.